**Pairing session: is this worker really federating?**

Priya and Tomás are reviewing a worker that calls the Claude API through an Anthropic SDK. It should use Workload Identity Federation (WIF), in which the SDK exchanges an identity provider's JWT for a short-lived Anthropic token under a federation rule.

**Tomás:** It authenticates, but with our old key.

**Priya:** Is `ANTHROPIC_API_KEY` still exported? That variable outranks federation, and so does `ANTHROPIC_AUTH_TOKEN`.

**Tomás:** It is. I'll set it to `""`.

**Priya:** Don't blank it. An empty value can still win its precedence slot, and then authentication fails with an empty credential. Run `unset ANTHROPIC_API_KEY`.

**Tomás:** Done. Now the SDK reports missing credentials.

**Priya:** No profile is active, so it needs three inputs: `ANTHROPIC_FEDERATION_RULE_ID`, `ANTHROPIC_ORGANIZATION_ID`, and the JWT through either `ANTHROPIC_IDENTITY_TOKEN` or `ANTHROPIC_IDENTITY_TOKEN_FILE`. With one absent, it doesn't exchange. Set all three or configure a profile.

**Tomás:** The organization ID was missing. Next result: `401`, `authentication_error`, `Authentication failed`. Can I get more from the body?

**Priya:** No. Every assertion denial reads that way, whichever check failed, so nobody can probe how a rule is configured. Open `https://platform.claude.com/keys/workload-identity?tab=history` in the Claude Console. The attempt's entry carries the deny reason.

**Tomás:** Found it and fixed it. The exchange succeeds, but one API call returns `403`. Back to the JWT?

**Priya:** The JWT already passed, because a token was minted. That token's scope doesn't reach the endpoint you called. Read the rule's `oauth_scope` and compare it with the OAuth scopes the endpoint needs.